**Q: I want to look at the instructions behind each stage of the clinical-trial-protocol-skill. Which file goes with which step?**

Each step of the full workflow in the clinical-trial-protocol-skill (anthropics/life-sciences repository) has its own subskill, a markdown instruction file in the `references/` directory:

- Step 0: `references/00-initialize-intervention.md`
- Step 1: `references/01-research-protocols.md`
- Step 2: `references/02-protocol-foundation.md`, covering protocol sections 1-6
- Step 3: `references/03-protocol-intervention.md`, covering sections 7-8
- Step 4: `references/04-protocol-operations.md`, covering sections 9-12
- Step 5: `references/05-concatenate-protocol.md`, which handles the final concatenation

The numeric prefix on each filename matches the step number. Claude is instructed to read each file only when its step executes.